# Decision guide: which Notion API write endpoint fits the change

The endpoint reference of the `notion-api` skill (notion plugin, `anthropics/claude-tag-plugins`) covers Notion API version 2025-09-03, in which a database is a container and each data source inside it owns a schema and rows. The endpoint to choose depends on which object is changing.

**If a new row or sub-page is needed,** use `POST /pages` with `{parent, properties, children?, icon?, cover?}`. A `data_source_id` parent produces a row, and a `page_id` parent produces a sub-page. No more than 100 blocks fit in `children`.

**If an existing page's properties, icon, cover or archived state change,** use `PATCH /pages/{id}` with `{properties?, archived?, icon?, cover?}`. Any property omitted from the body stays as it was.

**If a block's content changes,** use `PATCH /blocks/{id}` with `{<type>: {...}, archived?}`, where `<type>` is the block's type name. This call cannot change the block's `type`.

**If a block should be removed,** use `DELETE /blocks/{id}`. The delete is soft: the block is archived, and `PATCH {"archived": false}` restores it.

**If a new database is needed,** use `POST /databases` with `{parent:{page_id}, title, initial_data_source:{properties}}`. Exactly one of the `properties` must be of `title` type.

**If the database container changes,** meaning its `title`, `description`, `icon`, `is_inline` or `parent`, use `PATCH /databases/{id}`.

**If an existing database needs another data source,** use `POST /data_sources` with `{parent:{database_id}, title?, properties}`.

**If a schema changes,** use `PATCH /data_sources/{id}`, which updates `properties`, `title` or trash status. A property set to `null` there is deleted.